Up to one hour is the wait after a repository gets its first list of bots for Claude Code's PR Steward. During that period, a listed bot's pull request on github.com may see no start from PR Steward. Once the time has passed, post `@claude steward` as a comment. The delay concerns a `steward:` block newly added to `.claude/skills/steward/SKILL.md` in a repository that previously had no such block.